`fallbacks` and `betas` are the two arguments that add server-side fallback to a Python SDK request on the Claude API. Server-side fallback is a beta feature that retries a refused request on another model inside the same call. Pass `fallbacks="default"` and `betas=["server-side-fallback-2026-07-01"]` to `client.beta.messages.create` next to `model`, `max_tokens` and `messages`. With `stream=True`, the call returns events to iterate over.

```python
import anthropic

client = anthropic.Anthropic()

stream = client.beta.messages.create(
    model="claude-opus-5-6",
    max_tokens=1024,
    fallbacks="default",
    messages=[
        {
            "role": "user",
            "content": "How do I prevent buffer overflows in C?",
        },
    ],
    betas=["server-side-fallback-2026-07-01"],
    stream=True,
)
```